A week after a Windows rollout, a help-desk technician hears from a few early adopters that Claude can do less in their tasks than it does for colleagues on identical laptops. These people had installed Claude on their own before the company deployed it.

A leftover legacy `.exe` install of Claude Desktop can explain this. When an administrator provisions the `.msix` package for Claude Desktop on third-party (3P), an existing legacy `.exe` install isn't removed; it stays on the device. Anyone who opens the legacy copy gets only tasks without the virtual machine, which Claude Desktop runs on the device so that tasks have all their tools.

The technician should have the legacy install removed. The removal is done as each affected user, not from the system account or an elevated session.